**In Go, I assumed I'd read AWS keys myself and hand them to Anthropic's client for Bedrock. Is that how it's done?**

You don't have to. The SDK's `bedrock` package has an option that uses the default AWS credential provider chain:

```go
import (
	"context"
	"fmt"

	"github.com/anthropics/anthropic-sdk-go"
	"github.com/anthropics/anthropic-sdk-go/bedrock"
)
// ...
	client := anthropic.NewClient(
		bedrock.WithLoadDefaultConfig(context.Background()),
	)

	message, err := client.Messages.New(context.Background(), anthropic.MessageNewParams{
		Model:     "global.anthropic.claude-opus-4-6-v1",
		MaxTokens: 256,
		Messages: []anthropic.MessageParam{
			anthropic.NewUserMessage(anthropic.NewTextBlock("Hello, world")),
		},
	})
	if err != nil {
		panic(err)
	}
	fmt.Println(message.Content)
```

That call goes to Claude Opus 4.6 on Amazon Bedrock, and the reply arrives in `message.Content`. Models numbered 4.6 or lower don't support API version `2026-10-21` on Bedrock, which the latest SDK sends by default, so pin the last major SDK version before it to avoid a possible 400 error.